**Worked example: watching a ten-cent Managed Agents session reach its cap**

A market-analyst agent in Claude Managed Agents is asked for a competitive brief on observability platforms. Its session was created with a budget of `"10"`, meaning ten cents. The platform tracks the token cost of all the session's threads at public list prices against that limit. This Python loop (`anthropic>=0.121.0`) follows the run, with `session` being the object returned at creation:

```python
from decimal import Decimal

BETAS = ["managed-agents-2026-04-01"]

def usd(money) -> str:
    return f"${Decimal(money.amount) / 100:.2f}"

with client.beta.sessions.events.stream(session.id, betas=BETAS) as stream:
    for ev in stream:
        if ev.type == "session.usage":
            print(f"usage: {usd(ev.usage.list_cost)} of {usd(ev.budget.max_list_cost)}")
        elif ev.type == "session.status_idle":
            print(f"[idle] stop_reason={ev.stop_reason.type}")
            break
```

After a series of web searches, the output ends with:

```
usage: $0.12 of $0.10
[idle] stop_reason=budget_reached
```

The first line comes from the `session.usage` event, a snapshot delivered whenever the session settles into idle. It carries cumulative token counts, the tracked `list_cost` and the configured budget, so the cost is known without calling `sessions.retrieve`. The `usd` helper works on both values because returned costs share the budget's encoding, an integer string in minor units.

The second line comes from `session.status_idle`, the event that ends the loop. Had the agent finished within its budget, `ev.stop_reason.type` would have been `end_turn`. Here the running total reached the cap first, giving `budget_reached`. Raising the cap would let the brief continue from where the agent stopped.